**Q: My doctor's office uses athenahealth, and I've got a pile of blood pressure readings and a lab report I can't make sense of. If I hook my record up to Claude, can it graph the readings and explain the labs?**

Yes, both are uses that the athenahealth (beta) listing on the Claude marketplace names. Once your record is linked through the athenaPatient MCP connector, you can ask Claude to explain a lab result or to create charts of lab values or vitals, with blood pressure and heart rate given as examples. You can also ask it to review what happened at a recent visit. The listing adds that Claude is there to help you understand existing records and doesn't diagnose conditions or make clinical decisions.